A parser that reads Safety Cases both from Anthropic's beta Safety Cases API (Compliance API) and from Safety Case files in your cloud bucket must handle absent values in two forms. With no user profile for a flagged message, the file omits the key and the API returns `null`; the API also returns `null` once the message is over 28 days old. That field is `transcripts[].user_profile_id`. The explanation for a closure is always present on a closed case from the API, yet may be `null` in a file. That field is `status.reason`.